**My hook needs to inspect the files Claude is editing in a desktop-app worktree session. How does it find them? And which `CLAUDE.md` is in effect?**

Read the `cwd` field from the hook's input. In a Claude Code worktree session started from the desktop app, `cwd` gives the worktree's path, which is where the files Claude is working on live. Don't rely on `${CLAUDE_PROJECT_DIR}` for this: hook commands normally run in the main checkout's root and that variable points there. Some sessions are an exception, such as an SSH session opened on a subfolder of the repository, where hooks run in the worktree and the variable points at it.

As for instructions, `CLAUDE.md` files and `.claude/rules/` load from the worktree.